Midway through summarizing a board report, an operations director sees Claude for Word fail with a 500 error and messages the administrator who runs the company's LiteLLM gateway.

In the Claude for M365 add-ins on a third-party platform, a 500 or other server error means the LLM gateway or the cloud provider encountered an internal error. The director's part is to try the request again and contact the IT admin if the issue persists.

The administrator checks the gateway logs for upstream provider errors, meaning errors from the provider the gateway routes requests to. For LiteLLM, an example command is:

```
docker logs litellm
```

With another gateway, such as Portkey or Kong, the administrator looks in that gateway's logs for the same kind of upstream error.